**Q: Our admin opened the Verification Portal and can't find any ZDR terms to accept. We signed the Enterprise Frontier Safeguards ones, so maybe there's nothing left?**

A: There is something left. Vendors on Claude Platform whose end customers apply to Anthropic for zero data retention (ZDR) must accept the **Platform Zero Data Retention terms**, and the Enterprise Frontier Safeguards terms don't stand in for them. An admin who is allowed to accept terms does this in the Verification Portal, after you have separated traffic into a ZDR workspace and a 30-day-retention workspace (unless you use only a model for which Anthropic gave you a later date). If the terms aren't showing, ask your account team.